# Sorting SDK credentials into moved, kept and already bearer

The Anthropic SDK releases for API version `2026-10-21` send API keys as bearer tokens, meaning `Authorization: Bearer <key>`. Not every credential changes, though. In Python, TypeScript, Go, PHP and Ruby, each key setting falls into one of three groups.

**Moved from `X-Api-Key` to `Authorization`.** This group holds the main client and the AWS client of each language, along with `ANTHROPIC_API_KEY` and `ANTHROPIC_AWS_API_KEY`.

| Language | Main client setting | AWS client setting |
|---|---|---|
| Python | `api_key` of `Anthropic`, `AsyncAnthropic` | `api_key` of `AnthropicAWS` |
| TypeScript (v1) | `apiKey` option | `apiKey` in `@anthropic-ai/aws-sdk` |
| Go | `option.WithAPIKey` | `APIKey` in `aws.ClientConfig` |
| PHP | `apiKey` of `Anthropic\Client` | `apiKey` of `Anthropic\Aws\Client` |
| Ruby | `api_key:` of `Anthropic::Client` | `api_key:` of `Anthropic::AWSClient` |

The destination is the header that authentication tokens use already: `auth_token` in Python, `authToken` in TypeScript and PHP, and `auth_token:` in Ruby.

**Sent in `X-Api-Key`.** The Foundry clients make up this group: `AnthropicFoundry` in Python, `apiKey` in `@anthropic-ai/foundry-sdk`, `APIKey` in Go's `foundry.ClientConfig` (or `ANTHROPIC_FOUNDRY_API_KEY`), `Anthropic\Foundry\Client` in PHP and `Anthropic::FoundryClient` in Ruby.

**Bearer tokens before the upgrade.** Nothing moves for `AnthropicBedrockMantle` in Python, `apiKey` in `@anthropic-ai/bedrock-sdk`, `APIKey` in Go's `bedrock.MantleClientConfig`, `Anthropic\Bedrock\MantleClient` in PHP or `Anthropic::BedrockMantleClient` in Ruby.

Only the first group sends a different header after the upgrade than before it.